Common law reasonable notice that can run to months, ESA minimums and wrongful dismissal exposure apply in Canada. Fair Work Act minimum notice periods, unfair dismissal protections and the NES apply in Australia, while Singapore and other APAC jurisdictions have Employment Act and contract-based protections. None of these places has at-will employment, the US concept of terminating without cause or notice. This list appears in Step 5 of the hiring-review skill in the employment-legal plugin from Anthropic's claude-for-legal repository.